A quality engineer finds a work order that closed with no output, although a nonconformance report found bad parts from it. She wants to be sure that the morning report will not file it as harmless.

The `daily-production-report` skill in Anthropic's Claude for Manufacturing plugin routes records by mismatch class number before numbering any row. The class is decided from the record's own type and dates, never by recognising a part number. Classes 1, 2, 3, 4, 5 and 8 are exceptions or problems. Class 7, a date-window gap, is a coverage statement in the freshness banner. Class 6, a one-sided record, goes under "Checked, nothing wrong" unless it carries `contradicted_by`.

The skill's own example matches her case: WO-88412, closed with no output, is an exception labelled *"one-sided, contradicted by NCR-2026-0141"*, and it never sits under "nothing wrong".